# Review notes: a policy service behind a Claude Code HTTP hook

An HTTP hook in Claude Code receives event data as a POST request body and answers with a status code and response body, in place of exit codes and stdout. The service under review backs a `PreToolUse` hook and was planned to respond this way:

| Case | Planned response |
| :- | :- |
| No objection | 200, empty body |
| Command forbidden | 403 |
| Advice for Claude | 200, plain text |

**Empty 200: fine.** A 2xx with no body is success, the same as exit code 0 with no output.

**403: change it.** A non-2xx status is a non-blocking error, and after one the action goes ahead unless the hook's failure blocks it. To block a tool call or deny a permission, send a 2xx response whose JSON body holds the appropriate decision fields. Claude Code parses a JSON object body with the same JSON output schema that command hooks use, and a body that fails schema validation is also a non-blocking error.

**Plain text: change it.** Any other 2xx body is a non-blocking error, and Claude Code doesn't add the text to Claude's context.

**Outages: unhandled.** A connection failure is non-blocking, and a timeout cancels the hook. Add this field to the hook (v2.1.295 or later) so that a failed request or non-2xx status blocks the call:

```json
"onFailure": "block"
```

**Reuse on worktree events: check first.** These response rules don't cover events with their own failure contract, such as `WorktreeCreate`. For that event, any non-zero exit code, not just 2, makes worktree creation fail. For `WorktreeRemove`, any non-zero exit code fails the removal if the directory still exists afterward.